# Worked example: running a bulk job in an EFS workspace

A team on Claude Platform has a large set of product descriptions to summarize. Its workspace uses Enterprise Frontier Safeguards (EFS), the beta offering that provides Zero Data Retention (ZDR) through customer-owned storage and includes review of Safety Cases by the customer's own staff. The team is choosing between the Batch API and individual Messages API calls.

**Is the Batch API available?** That depends on the organization. EFS supports batches only in part, and some organizations have no Batch API access from an EFS workspace.

**What changes if it is available?** Two limits come with it. First, batches are not ZDR-eligible: their prompts and responses are held by Anthropic, outside the team's bucket, for up to 29 days. Second, the team's reviewers cannot review batch requests. A Transcript is the readable copy of a prompt and its response, and batches do not have one.

**What is the alternative?** Each description can go out as its own Messages API request. That path is open whether or not the organization has batch access. EFS covers Messages API requests in the workspace for any model, so the team can use a model with no data retention requirement and the requests remain under EFS.

**What if the inputs are uploaded files?** Files API uploads are stored by that feature for its own use, so EFS does not cover them, even when a Messages API request uses them. Code execution containers are excluded on the same grounds.